**Code review question: is a timeout on the MCP client worth adding in a Claude Managed Agents self-hosted worker, or can we skip it?**

Add it. Your worker calls a wrapped MCP server through an MCP client, and if that client has no timeout, a hung call becomes an error tool result only when a backstop fires. The backstop is a fallback limit that depends on the SDK:

- **Python:** the worker's tool call limit, 325 seconds.
- **Go:** the worker's tool call limit, also 325 seconds.
- **TypeScript:** the MCP SDK's default request timeout, about a minute.

Until the backstop fires, the hung call produces no error result. A timeout on the MCP client avoids that wait. Claude Managed Agents is in beta under the `managed-agents-2026-04-01` header.